**Several AppFollow AI Toolkit skills add things to tracking. What governs writes when Claude uses this plugin?**

The using-appfollow skill does. It is an always-loaded discipline that applies to every skill in the AppFollow AI Toolkit plugin, and it carries the instruction "Read this before calling any AppFollow MCP tool." For writes, it enforces a preview→approval→confirm ritual: a change is previewed first, then approved, then confirmed. The skill also enforces a shared vocabulary of MCP error codes, which the toolkit's skills have in common.